**I administer a Salesforce org. Am I right that the Windsor.ai for CRM plugin can do bulk changes and lead conversion, not just single-record edits?**

You are right. In Salesforce, the Windsor.ai for CRM plugin for Claude can create, update and delete records, and it can also update or upsert them in bulk. Upserting means updating a record that already exists or creating it when it doesn't. Converting leads is supported too. These operations run through Windsor.ai, and the plugin's crm-manage skill, which lists Salesforce among its CRMs, is described as making confirmed changes.